# Admin Triage Sheet: Which Claude Code Ceiling Did the Developer Hit?

Ask the developer for the exact wording on screen, because similar-sounding Claude Code messages have different causes and different owners.

| What the developer sees | What it is | What ends it |
| - | - | - |
| "You've hit your session limit" or "You've hit your weekly limit" | A seat-based usage window on a subscription plan | The reset time shown in the message |
| "You've hit your individual spend limit", "org's monthly spend limit", or "team's shared budget" | Usage credits have reached a spend limit you set | You increase the named limit |
| A spend limit message from a Claude apps gateway | A cap on your self-hosted gateway | You raise the cap, or it resets |
| A context or auto-compact warning | Not a usage limit | The developer reduces token usage |

**Session and weekly windows** cover all models together, so `/model` offers no way around them.

**Usage-credit spend limits** appear when the request would be billed to usage credits. Raise the limit at **Organization settings > Usage** (claude.ai/admin-settings/usage). If the message also gives a plan reset time, the developer can wait for it instead.

**Gateway caps** are set on the gateway itself and may be personal or shared. Requests stay blocked until you raise the cap or it resets, and a reset only helps when the cap is above $0.

**Context warnings** need no limit change from you. The conversation has come close to the auto-compact window, the threshold where Claude Code summarizes older history to make room.